**How the Daily brief quickstart is hosted**

The Daily brief quickstart in `anthropics/claude-quickstarts` runs on Claude Managed Agents, which are agents that Anthropic runs for the developer. It is set up as a scheduled deployment, which means the user has no server to keep alive. Six files define what it needs: the agent, its sandbox, its schedule, its memory, its spending cap and its credential vault. Those files are applied with the `ant apply` command.